**Q: Why does skill-creator push for explaining reasons in a skill rather than just listing instructions? And what if my feedback is only a grumpy one-liner?**

This is the "explain the why" principle in Anthropic's skill-creator skill, found in the claude-plugins-official repository. It tells Claude to try hard to explain the reasoning behind everything a skill asks the model to do. The skill's argument is that today's LLMs are smart, have good theory of mind, and can go beyond rote instructions when given a good harness.

Short or annoyed feedback doesn't change the task. Even when your comments are terse or frustrated, the skill instructs Claude to understand the task, what you actually wrote and why you wrote it, and then carry that understanding into the skill's instructions.